**Q: Two odd things in Claude Code on Bedrock lately: the to-do list vanished, and sessions open in auto mode. Are they connected?**

Both trace to the move to Claude Sonnet 5.6. Claude Code 2.1.354 (December 21, 2026) changed `sonnet` and `opusplan` to Sonnet 5.6 in most Amazon Bedrock regions, where they had used Sonnet 4.5, and on Claude Platform on AWS, where they had used Sonnet 4.6. That switch turns the to-do list off. This variable keeps it:

```bash
export CLAUDE_CODE_ENABLE_TODO_TOOLS=1
```

The same release changed terminal and VS Code sessions that were moved to Sonnet 5.6 on Amazon Bedrock to start in auto mode if no mode is set. Setting `disableAutoMode` to `"disable"` stops that.